Idle does not always mean finished in Claude Managed Agents (beta). A C# loop over a session's event stream exits in two situations: the session was terminated (`BetaManagedAgentsSessionStatusTerminatedEvent`), or it went idle for a reason other than requiring action. For the second, match `BetaManagedAgentsSessionStatusIdleEvent` and confirm that its `StopReason.Value` is not a `BetaManagedAgentsSessionRequiresAction`. A refusal can appear in that same event's `StopDetails`.

```csharp
await foreach (var e in stream.Enumerate())
{
    if (e.Value is BetaManagedAgentsSessionStatusTerminatedEvent) break;
    if (e.Value is BetaManagedAgentsSessionStatusIdleEvent idle
        && idle.StopReason.Value is not BetaManagedAgentsSessionRequiresAction)
    {
        Console.WriteLine(idle.StopDetails);
        break;
    }
}
```